The Member Nomination Checklist in SEP-2148 (MCP Contributor Ladder, created 2026-01-15) is the template for nominating someone as a Member of the Model Context Protocol project. It records GitHub handles for the nominee and sponsors, who must represent 2 or more different organizations, then gathers evidence of contributions and the sponsors' attestations.

```
**Nominee:** [GitHub handle]
**Sponsors:** [GitHub handles]
  - **Organizations represented:** [Must be 2+ different orgs among sponsors]

**Contributions:**
- [ ] Link to merged PR(s)
- [ ] Link to issues filed/triaged
- [ ] Link to discussions participated in
- [ ] Duration of participation: [X months]

**Sponsor Attestations:**
Sponsors confirm
- [ ] Sponsors confirm nominee demonstrates community values
- [ ] Sponsors confirm nominee demonstrates sustained engagement
```